Results that vary between runs, a phase that stays open without any thread being created, and the first run after the agent's system prompt was edited all call for the same step in the Claude Managed Agents beta. Events and threads show only part of how a run was organized. In these three cases it pays to spend a turn asking the agent to print the run's dynamic workflow.